The company-owned add-on that a sports analytics firm built for its scouts passes scanning, yet a script can't add it to their Slack setup. It turns out the scouting group has its own install preference for it.

In the Claude Tag API (beta, Claude Enterprise organizations only), adding a plugin to a Bundle, the instructions and access attached to Slack channels, returns `400` with `plugin_not_available` when organization settings block it:

* A group of members has its own installation setting for the plugin.
* An administrator set the plugin to `not_available`.
* The plugin has no organization-wide setting, and an administrator set its marketplace's default to `not_available`.
* The organization turned skills off in claude.ai. Plugins Anthropic publishes for Claude Tag are exempt from this one.

The first case applies here. A setting that reads `not_available` only because nobody chose one doesn't block adding.